Scrolling through the instructions for a video studio's production assistant now takes a while. Procedures for shoot scheduling, caption review and final delivery each run to many steps, although any one request to Claude needs only one of them.

The instructions form an Agent Skill on Claude Platform. Claude reads a Skill's `SKILL.md` when the Skill becomes relevant, and it reads additional files only as needed. Once workflows grow large or complicated with many steps, consider moving them into separate files and telling Claude to read the appropriate one for the current task. With the studio's own file names:

```markdown
Read the file that matches the current task:

**Scheduling a shoot**: See [scheduling.md](scheduling.md)
**Reviewing captions**: See [captions.md](captions.md)
**Delivering a final cut**: See [delivery.md](delivery.md)
```

Link each file directly from `SKILL.md`, one level deep, because Claude might only partially read files that are referenced from other referenced files.